**Q: A major version bump usually just means new features, right? Our service runs Python 3.9 and passes `temperature` on Messages calls. Can we take Anthropic Python SDK v1.0 as is?**

No, both details block the upgrade. Anthropic Python SDK v1.0, released August 20, 2026, requires Python 3.10 or later, so a 3.9 runtime has to move first.

The release also removes long-deprecated surface. The removals include:

* the `temperature`, `top_p`, and `top_k` parameters on Messages methods
* the legacy Text Completions API
* `compaction_control`, the tool runner's client-side compaction option

Search your code for all three groups, and drop the `temperature` argument from your Messages calls. This list isn't exhaustive. The v1 migration guide in the `anthropic-sdk-python` GitHub repository shows every change with before-and-after snippets.